Suppose no thread in a Claude Managed Agents (beta) session is working and one thread is waiting on your client: the session reports `idle`. If at least one thread is `running` instead, the session reports `running`. There is a further case, in which a running workflow run can keep the session `running` although none of the run's threads is working. These values come from the session's `status` field, which aggregates all agent activity.